**How to prepare a New Zealand grant application with Community Funding NZ**

Community Funding NZ is All Too Human's plugin in the Claude marketplace for researching New Zealand community grant funders. It has no login and no cost. Its three built-in prompts, which are ready-made guides for common jobs, supply the first three steps below.

1. **Find funders for the project.** Run the first prompt. The database records what each funder funds, where it funds, who is eligible and the typical amounts, and these details show whether a funder suits the project.
2. **Prepare the application.** The second prompt works through the funder's own questions. Community Funding NZ holds the actual application form questions in many cases. It also lists each funder's required documents and the common mistakes that get applications declined.
3. **Draft the application.** The third prompt writes in the funder's language. The database keeps each funder's own priorities and preferred language.
4. **Check the dates.** Opening and closing dates for funding rounds are included only where All Too Human has them.
5. **Confirm on the funder's own website before applying.** All Too Human says that its own crawler keeps the data fresh and that the company reviews it. It also warns that deadlines and criteria can change, so this check should always be made.

The built-in prompts are optional. A user can instead describe the job in plain English and let the AI call whichever tools it needs.